A product manager for a real-estate assistant notices that a saved note about a buyer's budget looks wrong. She asks her developer, Tomás, what kind of record would tell them what changed and who changed it.

On Amazon Bedrock, the beta Claude API endpoint Retrieve a Memory Version returns that record. The response is a `BetaManagedAgentsBedrockMemoryVersion` object, which is one entry in a memory's history on Amazon Bedrock. Each object covers a single change and identifies who made it.

Tomás requests it with the store's ID and the version's ID:

```
GET /anthropic/v1/memory_stores/{memory_store_id}/memory_versions/{memory_version_id}
```

Because one object describes one change, it does not give him the note's whole history. In Anthropic's example response, `operation` is `"created"`, `created_at` holds a timestamp, and `created_by` identifies the actor behind the change.